An in-house helper at a subtitle-translation company prepends `https://api.anthropic.com/v1/organizations` to every administrative path and attaches an `org:admin` access token. The company uses Claude Models on Google Cloud (Google managed), and the next task is choosing the encryption keys or buckets for a single user profile.

That request doesn't fit the helper. Among the Admin API's sensitive actions (requests that can change access, weaken protections or move data, and that need an access token by default), all paths sit under `/v1/organizations` apart from this one:

```
POST /v1/user_profiles/{user_profile_id}/providers/google/data_controls
```

The scope differs as well: the access token needs `user:developer` or `workspace:developer` instead of `org:admin`. The developer adds a special case for both the prefix and the token. The project-level request, `POST /v1/organizations/providers/google/projects/{project_number}/data_controls`, still follows the usual pattern.